An administrator at a logistics firm wants staff to add Claude Code plugin catalogs from the company's GitHub account without her listing forty repositories one by one.

`strictKnownMarketplaces` is the allowlist, and it holds marketplace sources, objects that say where a `marketplace.json` is fetched from. A `github` entry allows the same `repo`, `ref`, and `path`, and its `repo` may be written as `owner/*`:

```json
{
  "source": "github",
  "repo": "acme-logistics/*"
}
```

Other types match on their own fields. A `git` entry allows the same URL, `ref`, and `path`. A `url` entry allows the same URL. Entries of type `file` and `directory` allow the same path.

The wildcard doesn't carry over to registration. `claude plugin marketplace add` rejects `owner/*`, and in `extraKnownMarketplaces` Claude Code takes it literally and the clone fails.